**How the re:Invent 2025 coding agent spots terminal errors**

If tool output contains "prompt is too long", "JSON buffer size" or "image size error", the agent in Anthropic's Long-Horizon Coding Agent Demo regards the situation as terminal. Detection works by matching those strings in the text that tools return. According to the onboarding guide of the riv2025-long-horizon-coding-agent-demo repository, now archived, the matching happens in `claude_code.py`, inside the function `_detect_completion_signal()`.